**Claude's response had empty `content` right after my "running" result. Where does the final result go now?**

Into that same last `user` message. An async tools loop on the Claude Messages API leaves an empty response out of `messages`, so nothing follows your results. Anthropic's Python loop pops the message and rebuilds it, and a call's newer result replaces its older one:

```python
if last_results:
    messages.pop()
for result in results:
    last_results[result["tool_use_id"]] = result
messages.append({"role": "user", "content": list(last_results.values())})
```

`last_results` maps `tool_use` ids to the last message's results and is cleared whenever a response is stored. Replacing is right when a final result follows a call's first `running` result. If you send progress updates for running calls, different rules apply, so don't reuse this logic unchanged.